# Questions and answers: defining the Claude API web fetch tool

*What is the minimal definition?*
In the beta Messages endpoint (`POST /v1/messages`), version `web_fetch_20250910` needs only its type and its name:

```json
{"type": "web_fetch_20250910", "name": "web_fetch"}
```

The model calls the tool by that name, and `tool_use` blocks carry the same name.

*What else can the definition contain?*
Ten optional fields are available: `allowed_callers`, `allowed_domains`, `blocked_domains`, `cache_control`, `citations`, `defer_loading`, `max_content_tokens`, `max_uses`, `strict` and `url_sources`.

*How do I control which domains are fetched?*
Two arrays of strings handle domains. Put the domains that fetching is allowed from in `allowed_domains`. Put the domains that fetching is blocked from in `blocked_domains`. This definition blocks one domain:

```json
{
  "type": "web_fetch_20250910",
  "name": "web_fetch",
  "blocked_domains": ["example.org"]
}
```

*Are citations on when I add the tool?*
They are not. The `citations` field holds the citations configuration for fetched documents, and the default state is disabled.

*Which values go in `allowed_callers`?*
The array draws on four strings: `"direct"`, `"code_execution_20250825"`, `"code_execution_20260120"` and `"code_execution_20260521"`. The field is not special to web fetch. The same optional array with the same four values exists on the text editor tool `text_editor_20250728` and on the web search versions `web_search_20250305` and `web_search_20260209`.